**Setup turn and later runs compared: the floor view in `daily-production-report`**

The `daily-production-report` skill in Anthropic's claude-for-manufacturing plugin handles a plant's floor layout in two different roles. Both are governed by the floor layout contract (`floor-layout.md`, contract version 2), and both occur at step 9a of the skill.

| | Setup turn | Every later run |
|---|---|---|
| Role in the contract | Emits the layout | Consumes the layout |
| Access | Writes | Reads only |
| Condition | An attended turn, in which the person has confirmed the matches and typed a name or role | Draws the floor view from the stored layout |
| Floor plan file | The plant manager gives it to Claude once | No re-upload, in any new task |

The division explains why the contract exists. One attended turn produces a layout that a person has confirmed, and all subsequent reports use it to draw each machine's figures where that machine sits on the floor. The contract is assigned to chain 3, in which the morning report inside the pulse reads the same plant profile.

A later run cannot change the layout, and it reports mismatches between the drawing and the plant's data in two lists. The contract's worked example shows one case of each:

- A machine found in the data but on no layout row, such as `HAAS-UMC-01`, appears in every report under *Not on the floor plan*, and its figures are shown there.
- A shape found on the drawing but in no data, such as `Bar saw`, is drawn as a neutral outline and appears under *On the plan, not in the data*.